**Consent-required keys: `inferenceGatewayBaseUrl` and `inferenceGatewayOidc`**

`inferenceGatewayBaseUrl` (the gateway URL) and `inferenceGatewayOidc` (the deprecated identity provider object for gateway sign-in) are consent-required keys in Claude Desktop on third-party (3P). A value that a bootstrap server delivers takes effect only after the user approves it, unless machine-scoped device management set that server's address. The `trustBootstrapDelivery` key overrides this default. No approval is needed for a value set in an MDM profile, the local configuration file or the Enterprise Admin Console.